**Q: Is there an official Zoom tool for checking whether a device or network connection is working?**

Zoom's `probesdk-web` repository does that job. The partner-built Zoom plugin in Anthropic's knowledge-work-plugins repository includes a curated list of official Zoom repositories in `skills/general/references/community-repos.md`, and it describes `probesdk-web` with the words "Test device/network/server connection". That covers three things: the device, the network and the server connection. It is the only entry under the list's Tooling & Utilities heading, where it is classed as an official tool by Zoom and not as a sample. The repository is at github.com/zoom/probesdk-web.